The Self-Rendered approach, in which a Windows app uses `IZoomSDKRenderer` with raw data and draws Zoom video itself, is what the Zoom plugin's Meeting SDK (Windows) skill recommends for two particular kinds of app. One kind needs meeting participants shown in separate windows. The other does computer vision or machine learning on the video. The skill belongs to the partner-built Zoom plugin in Anthropic's knowledge-work-plugins repository, and it describes Self-Rendered as giving raw YUV420 frames per participant.